Writing a query over OpenTelemetry trace data from Claude Platform depends on exact span names and exact attributes, and on knowing which spans are parents or children of which. Guessing is unnecessary, because Claude Platform lists names, parent and child relationships and attributes in one place, the span reference: `https://platform.claude.com/docs/en/api/opentelemetry/spans.md`.